A pub-quiz app verifies answers online using a recent version of Claude's search tool. After the developer switches models, requests fail with a 400 error that asks for a setting he never wrote.

The setting is `allowed_callers`, accepted by every version of the web search tool in the Messages API. It determines whether Claude searches directly or from code execution. The latter is dynamic filtering, where code trims results before they reach the context window. On `web_search_20260209` and later, the default is `["code_execution_20260120"]`, not `["direct"]`. Models that don't support programmatic tool calling need the direct value, and the API returns that 400 without it:

```json
{"type": "web_search_20260209", "name": "web_search", "allowed_callers": ["direct"]}
```

This turns dynamic filtering off. To keep the filtering, leave the default and use a Claude 4.6 or later model, or Claude Mythos Preview, on a platform that offers it.